To decide whether an agent in Claude Managed Agents (beta) has finished a job that used workflow runs (background executions of agent-written programs that run many agents), do not stop at the first idle. Check that no run you watched being created is still missing its closing event, `workflow_run.status_ended`. Then wait for a later idle that you did not trigger yourself, for example by interrupting. The event you want is `session.status_idle`, and its `stop_reason` has to be `end_turn`.